**Q: Is the Claude Platform on AWS offered in every AWS region?**

Anthropic did not say every region. In its May 11, 2026 announcement, it said the Claude Platform on AWS would be available in most AWS commercial regions. It also said the platform would support two inference geographies: global and U.S. Regional availability does not mean that AWS processes the data, since Anthropic operates the Claude Platform on AWS and data is processed outside the AWS boundary. For companies with strict regional data residency requirements, Anthropic describes Claude on Amazon Bedrock, which keeps AWS as the data processor, as a good fit.